**Q: Our Zoom Contact Center integration started acting differently after a release. My guess is that a deprecated callback we relied on was changed. Is that plausible?**

Yes, a deprecated callback being removed or changed is one of the likely causes listed for this symptom. The list comes from "Common Drift and Breaks", the Contact Center troubleshooting guide in the partner-built Zoom plugin for Claude, found in anthropics/knowledge-work-plugins. Two other likely causes sit beside it. A minimum version enforcement date may have been reached, or the SDK may have introduced new defaults in channel behavior. To investigate, the guide suggests confirming the production SDK version and reviewing the changelog and deprecation notes.